While testing his team's setup, Kofi wonders whether a session could reach a blocked folder in the user directory by asking for it through a shortcut-like link or a differently capitalized name.

In Anthropic Sandbox Runtime (srt) on Windows, which is in alpha, a session cannot grant its way to an exclusion, meaning a path kept out of the profile read grant. When a path the session would grant reaches an excluded one, `initialize()` rejects with `profile_exclusion_read_grant` before granting anything. The comparison uses the exclusions recorded with the grant, both built-in and added, and it happens after resolving links, junctions, short names and case. The command `srt-win acl grant` makes the same check itself.

One condition matters for Kofi's test machine: when no grant is recorded, none of this applies, because nothing in the profile is readable by default then.